# How to report performance for a Programmatic Tool Calling agent in Python

Programmatic Tool Calling (PTC) is the Claude API approach in which Claude writes code that invokes tools inside the code execution environment instead of making a round trip through the model for each call. To judge a PTC agent, report the three metrics used in the Claude Cookbook tutorial of November 24, 2025: API calls to Claude, total tokens and elapsed time. That tutorial requires Python 3.11 or higher and Anthropic Python SDK 0.72 or later.

1. Keep the run's conversation history, token total and elapsed seconds. Here they are `conversation_ptc`, `total_tokens_ptc` and `elapsed_time_ptc`.
2. Derive the printed call count from the history by counting messages whose role is `assistant`.
3. Print all three values:

```python
print("Performance Metrics:")
print(
    f" Total API calls to Claude: {len([m for m in conversation_ptc if m['role'] == 'assistant'])}"
)
print(f" Total tokens used: {total_tokens_ptc:,}")
print(f" Total time taken: {elapsed_time_ptc:.2f}s")
```

For the tutorial's analysis of a team's Q3 travel expenses on `claude-sonnet-4-6`, the output was:

```
Performance Metrics:
  Total API calls to Claude: 3
  Total tokens used: 15,919
  Total time taken: 34.88s
```

Keep run totals separate from per-response usage. The 15,919 tokens and 34.88 seconds covered the complete run. The final response alone accounted for 5,816 tokens, split into 5,611 input and 205 output, although the mock expense API behind the run can produce several hundred metadata-heavy records for a single employee. All of these numbers came from one example with mock data on `claude-sonnet-4-6`.